**True or false: scripting EFS customer-owned storage**

These statements concern Admin API requests that set up customer-owned storage, a bucket in your own cloud account for a workspace's Sealed Safety Data. The feature is part of Enterprise Frontier Safeguards (EFS), which is in beta.

**1. "If I set `ANTHROPIC_AUTH_TOKEN`, an `ANTHROPIC_API_KEY` left in my shell does no harm."**
False. The API key wins when both variables exist, in the `ant` CLI and in the Anthropic SDKs. Run `unset ANTHROPIC_API_KEY` so that the `org:admin` access token is the credential that goes out.

**2. "I can save the `org:admin` token once and reuse it indefinitely."**
False. The token lives only a short time. A 401 response is the signal to get a fresh one.

**3. "The `ant` CLI needs no `--beta` flag for External Storage requests."**
True. An External Storage is Anthropic's record of your bucket, and on those requests the CLI supplies `anthropic-beta: efs-2026-10-01` unprompted.

**4. "So the CLI also covers the beta when I attach the bucket to a workspace."**
False. Attaching and detaching are workspace requests that set `inference_data_privacy`, and the CLI omits the header there. Add it to the command:

```bash
--beta efs-2026-10-01
```

**5. "A Rust program needs an extra setup step before it can make these calls."**
True. The Anthropic Rust SDK exposes its Admin API methods only with the `admin` feature on. Enable it with `cargo add anthropic --features admin`.